**Q: What is Canopy supposed to show while content loads, and how does a page appear once it's ready?**

The Canopy build plan (`prompts/canopy/BUILD_PLAN.md` in Anthropic's archived `riv2025-long-horizon-coding-agent-demo` repository) covers both moments for its JIRA-like project management app.

For loading, it names three states: skeletons, which are placeholder shapes with a shimmer animation; a spinner, which is a rotating circle on a 1s infinite loop; and a progress bar with a smooth width transition.

For arrival, it calls for an orchestrated entrance, in which elements appear in a staggered sequence. Cards enter on page load with a 50ms delay each, and board columns slide up with a 100ms delay each. Issue cards fade in with a slight upward motion.